**How MCP filesystem operations are to be shown in working code**

Two servers, implemented independently of each other, must exercise the adopted filesystem operations for Model Context Protocol (MCP) Resources, and they must do so against the same client. On the SDK side, a single reference implementation is not sufficient: a minimum of two Tier 1 SDKs must have one. Both requirements belong to the success criteria of the MCP Filesystems Working Group.